**Q: I'm new to the Anthropic TypeScript SDK. There's supposed to be a way to look at and change the Google data controls on a user profile. Is changing them a PUT or a PATCH?**

It is a POST. The beta methods are under `client.beta.userProfiles.providers.google.dataControls`, and each takes the user profile's ID as its first argument. `retrieve` reads the controls with a GET request, and `update` changes them with a POST request.

```ts
const current = await client.beta.userProfiles.providers.google.dataControls.retrieve(userProfileID, { ...params });
const changed = await client.beta.userProfiles.providers.google.dataControls.update(userProfileID, { ...params });
```

One path serves both calls: /v1/user_profiles/{user_profile_id}/providers/google/data_controls. The return type is also shared, so reading and updating each give you a `BetaGoogleManagedDataControls`.